Many of the caregivers that a home care branch manager supervises prefer to speak Spanish on the phone, and a few clients speak other languages. He asks whether an automated voice line could cope.

Zingage, an AI agent platform for home-based care that uses Claude as its reasoning layer, handles multilingual calls natively. According to Anthropic's case study, the system detects the language directly from the caller's speech. At the time of the study, English and Spanish were fully live, and additional languages were in development. For the manager, this means that Spanish-speaking caregivers fall within what was reported as working. His clients who speak other languages do not, since only those two languages were described as fully live.